Developers who run Claude through Amazon Bedrock or Google Vertex AI should not design around uploading a file once and pointing to it by ID in later messages. Neither platform offers that capability. Code that depends on a `file_id` inside a Messages API content block relies on the Files API, which is unavailable on both Bedrock and Vertex AI.